**Q: My instinct is to leave the `model` line out of most Claude Code slash commands and add it only when there's a reason. Does Anthropic's guidance agree?**

It does. The first best practice for `model` in the frontmatter reference of Anthropic's plugin-dev plugin is "Omit unless specific need". The field specifies which Claude model executes the command, and without it the command inherits from the conversation.

Three more practices cover the cases where you do set it. The reference says to use `haiku` for speed when possible, to reserve `opus` for genuinely complex tasks, and to test with different models to find the right balance. A simple formatting command is one of its examples for `haiku`:

```yaml
---
description: Format code file
model: haiku
---
```